An engineer who has built authorization code flows before will recognize the shape of a login with a Claude account. The app obtains a code, the flow uses Proof Key for Code Exchange (PKCE), and the outcome is an ID token that is signed. The identity provider on the other side is Anthropic, acting as the OpenID provider through Claude Platform OAuth. The protocol is OpenID Connect (OIDC), and the feature built on it is signing in with Claude, currently in beta.